A gateway credential changes who pays for Claude Code usage. When developers connect through a gateway (the proxy their organization runs in front of a model provider) and authenticate with a gateway credential, the usage is billed at API rates to the organization's provider account. The developers' claude.ai subscriptions are neither used nor charged for it.